Removing an encryption key entry from Claude and destroying the key in a key management service (KMS) are two distinct actions. The reason lies in where each item is stored: the actual key stays in the KMS that your organization runs or uses, while Claude holds a record that refers to that key. This arrangement is how customer-managed encryption keys, abbreviated CMEK, work in Claude.